Hobbyists using a bicycle-repair chat app often type a question, pick up a wrench, and return some minutes later. The developer already uses prompt caching on the Claude API yet sees more cache writes than expected.

The setting to examine is the cache duration: 5 minutes by default, or 1 hour. Writes bill at 1.25x the input price for the 5-minute cache and 2x for the 1-hour cache, so the better choice depends on how often a turn follows a pause. In Anthropic's measurements, with 1 turn in 10 arriving after a pause, the 5-minute default cost 54% more. With 1 turn in 20, the two cost about the same.

The 1-hour duration has no quality cost, and on earlier models it stayed warm after a pause. The developer should count the gaps between requests in real sessions and choose from that ratio.